An internal evaluation dashboard, written in Java, lets engineers type the name of a Claude model into a settings field. Its developer maps each typed name to a constant with a long switch statement, and gets stuck when a name has no matching constant. He looks for a builder on `Model` and finds none.

In the Anthropic Java SDK, `Model` is an enum-like class, and such classes have neither a builder nor `toBuilder()`. There are two ways to get a value. When a constant exists, use it, for example `Model.CLAUDE_OPUS_5_6`. When none exists, call `of()`:

```java
MessageCreateParams params = MessageCreateParams.builder()
    .maxTokens(1024L)
    .addUserMessage("Hello, Claude")
    .model(Model.of(nameFromSettings))
    .build();
```

Here `nameFromSettings` is the text from the settings field. Passing a raw `JsonValue` for `model` is no substitute, because `create()` and `createStreaming()` then throw an `AnthropicInvalidDataException`.